**Checking for a Claude Science update right away on a Mac**

To look for an update immediately on macOS, a person whose Claude Science desktop app runs in its own window chooses **Claude Science > Check for App Updates…** from the menu bar. Without that step, the windowed app fetches updates itself and applies them at quit. A copy that runs in a browser tab instead announces **Update available** after a background check and installs through **Restart to update**. An in-app update may be what moves the app from tab to window. This standalone app is closed, and its access stopped on December 16, 2026 (Enterprise on January 8, 2027).